There can be a period in which a receiver gets signed webhook requests from Anthropic that it cannot yet verify. The period opens when the organization webhook endpoint is created, since deliveries can start right then, and it lasts until the signing secret is regenerated and stored. This applies to endpoints managed by the `anthropic_beta_organization_webhook` resource in the Anthropic Terraform provider.